**I came across the phrase "adversity feature" in Anthropic's Bio-Research plugin and it sounds odd to me. Is that a software feature, like a setting I can switch on?**

No, it names a mindset. The Adversity Response Planning skill in the Bio-Research plugin likens the term to a "rock garden" on a mountain bike trail. The point of the comparison is that adversity should not be seen as an obstacle, because it gives a researcher the chance to develop skill and to improve the project. The skill states its core principle in the same words: "Capitalize on the 'adversity feature'".